On the staging server of a weather-alert summarizer for farmers, the model name was the only thing that changed: it now reads `claude-opus-5-6`. Requests that used to succeed are rejected with a 400 error, and the developer wants a short list of places to look.

With Claude Opus 5.6, three request settings deserve an early check: forced tool use, prefill, and sampling parameters. Each is among the settings that can return a 400 error on this model, so the developer should search the request-building code for all three.

If none of them turns up, the search continues, because these are examples and not necessarily every cause. On the Claude API, for instance, Claude Opus 5.6 also returns a 400 error when a request doesn't meet its data retention requirement, which is 30-day retention unless the organization is eligible to use the model with zero data retention.